**Decision guide: what cash-flow-snapshot tells Claude to do in five situations**

This guide covers cash-flow-snapshot, the 30/60/90-day cash forecasting skill in Anthropic's Small Business plugin, found in the GitHub repository anthropics/knowledge-work-plugins. Each entry pairs a situation with the action that the skill prescribes.

**A connector (a live link to a service such as a ledger or payment processor) returns unexpected data, or variance is extreme.** Claude loads `reference/gotchas.md`.

**The data arrives in a new shape and the output format has to be modeled for it.** The file to load here is `reference/examples/worked-example.md`.

**A total is about to be quoted from a QuickBooks summary object.** The skill warns that these summary fields can be wrong, so `shared/quickbooks-report-traps.md` must be read first. The number should then come from adding up the rows or from the detail call.

**The owner wants the flow to use a tool that isn't connected or listed.** Refusal is not the instruction, since the named connectors are the paths that have been tested and do not mark a limit. Claude offers `build-connector`, which begins with the connector directory and uses Zapier when the directory has no answer. Hand-building against a raw API is ruled out. Once connected, the new tool is treated like every other optional connector in the skill and sits under the same approval gates.

**The owner asks which command sets up a recurring forecast.** There is no such command. The skill can be scheduled as one of its own properties, and its monthly preset delivers a cash heads-up before the month turns.